**Q: We've switched on auto-approval in OpenShell. How would I tell from the audit trail that no human approved a given proposal?**

Look at the actor and the audit event. NVIDIA OpenShell's policy advisor guide (v0.1.2) says that when auto-approval is enabled and the prover, the gateway's automated check on proposals, finds nothing new, the gateway approves the proposal chunk (one accepted operation) with actor `system:auto`. The `CONFIG:APPROVED` audit event then carries `auto=true`, `source=<mode>`, `prover_delta=empty` and `resolved_from=<gateway|sandbox>`. On the agent's side, the `/wait` call on that chunk returns approved in about 1 second. If the prover does find something, or if `proposal_approval_mode` is `"manual"` or unset, the chunk lands in `pending` for human review instead.